**Reconnecting to a session with async tools**

Reconnecting means reopening a Claude Managed Agents (beta) event stream after it dropped or after the server ended it, which can happen with no error following several minutes without an event. In a session with async tools, the earlier events can't be skipped: calls that the agent made during the gap still need the client's answers. Recording each call's ID before starting it, and its result before sending it, in storage that outlives the client prepares for this step.